The `scheduled_task_id` field, with prefix `trig_`, points from a Compliance API remote session (Claude Enterprise only) to the task whose run started it. That task might have ceased to exist. The value is `null` whenever no task is recorded, even if a task did start or run in the session. A run continuing an existing session leaves the field as it was. The remote session list offers no filter on it, and the task's name and schedule appear in no session field.